Error handling by HTTP status or by API error code got its own client error classes in the Anthropic TypeScript SDK on 2026-11-04, when version 1.5.0 shipped. Types for error details and new values for the error type were part of the release as well. Code that inspects an `APIError` could, from that version, read `errorCode`, `details` and `apiMessage` on it.